**Q: Wouldn't it be simpler to create one gateway credential and let the whole engineering team share it for Claude Code?**

It looks simpler, but the rollout sequence for an LLM gateway has you issue each developer their own gateway credential, for two reasons. First, an individual credential attributes Claude Code usage to that developer, which supports the gateway's per-developer usage tracking. Second, offboarding becomes a small job: when someone leaves, you revoke just one credential.

A gateway credential is what a developer holds in place of the provider key. The provider key stays server-side on the gateway, which sits between Claude Code and your provider and uses that key to authenticate the requests it forwards.